**Interview question: two writers, one agent**

*Prompt.* "An admin dashboard and a deploy job both modify the same Claude Managed Agents agent through `POST /v1/agents/{id}`. How do you handle collisions?"

*What a strong candidate covers.*

The candidate starts from the optional `version` field of the update. When it is present (an integer of at least 1), it works as an optimistic concurrency check: the API compares it with the agent's current version and answers 409 on a mismatch. The dashboard is an interactive caller, so it should send `version`, which is also the recommended default.

```json
{"version": 7, "system": "You triage bug reports."}
```

If the agent has moved to version 8, this request gets a 409. That holds even when version 8 already contains that exact prompt. The dashboard re-reads the agent and retries.

Next comes the deploy job. Without `version`, an update goes through unconditionally. Should two such writes overlap, the later one silently displaces the earlier, and neither side sees an error. This mode fits a hand-rolled sync loop that owns the agent, such as a CI script calling `agents.update()` with definitions checked into a repository. The candidate should notice that the job here shares the agent with a dashboard, so dropping `version` puts concurrent dashboard edits at risk.

*A weak answer to watch for.* Some candidates say that `version` on an update chooses which configuration runs. That describes the other optional `version`, the one in a session's agent reference, which pins the agent version that a session uses. On an update the field only guards the write.